One argument in a signing command, `-extfile data/tls.ext`, points at a file that a planetarium's developer hasn't written yet. She is connecting Claude to private show-schedule tools and needs to know what goes in it.

The command comes from the quickstart for MCP tunnels, the Claude Platform research preview that lets Claude call a private MCP server. The file lists extensions for the proxy's server certificate and has three lines. On macOS or Linux, with `TUNNEL_DOMAIN` already exported:

```bash
cat > data/tls.ext <<EOF
subjectAltName = DNS:${TUNNEL_DOMAIN},DNS:*.${TUNNEL_DOMAIN}
authorityKeyIdentifier = keyid,issuer
extendedKeyUsage = serverAuth
EOF
```

The `subjectAltName` line names both the tunnel domain (such as `abcd1234.tunnel.anthropic.com`) and its wildcard. The sample server's host, `echo.<your-tunnel-domain>`, fits the wildcard form. The other two lines set the authority key identifier and the `serverAuth` key usage.